A bicycle shop's returns system uses one agent to read customer emails and another to change order records. The developer put both in a single session and assumed the email reader was walled off from the other agent's files and keys.

In Claude Managed Agents (beta), all agents in one multiagent session share the sandbox, the files in it, and the credentials from the session's vaults, which store secrets. Dividing roles inside a session separates two things only: each agent's tools and each agent's conversation.

A stronger split uses two sessions, each with its own environment and its own vault. The email-reading session runs without the order system's credential, and the record-changing session has it. The shop's application sits between them and passes only fixed fields, such as an order ID, so the free text of an email does not travel to the session that acts.